# Session Event Types in the Rust SDK for Managed Agents

A client talks to a Claude Managed Agents session through events. In Anthropic's Rust SDK the entry point is `client.beta().sessions().events()`, a beta API whose methods attach their own beta header. The module `anthropic::types::beta::sessions::events` holds the types involved:

- `BetaManagedAgentsStreamSessionEvents`: events read from the stream.
- `BetaManagedAgentsEventParams`: events the client sends.
- `EventSendParams`: the request that carries them to a session.
- `BetaManagedAgentsAgentEvaluatedPermission`: a tool call's permission, such as `Allow`, `Ask` or `Deny`.
- `BetaManagedAgentsUserToolConfirmationResult`: the `Allow` or `Deny` decision in a confirmation.

Each streamed variant has its own fields. `AgentMessage` does not expose one string. Its `content` is a list of `BetaManagedAgentsAgentMessageContentBlock` values, so displaying output means picking out the `Text` variants and reading each block's `text`.

`AgentMcpToolUse`, the event for a call to a tool on an MCP server, has `id`, `name`, `input` and `mcp_server_name`. Joining server and tool with `format!("{}/{}", call.mcp_server_name, call.name)` produces a qualified name for an approval check.

The stream also includes variants beginning with `User`. One of them, `UserCustomToolResult`, says that a custom tool call (one your code would execute) already has a result, and identifies it by `custom_tool_use_id`. Since the server's result may show up ahead of the matching `AgentCustomToolUse` event, a client remembers these IDs in a set, removes them from any approved calls still waiting, and declines to run a call whose ID is recorded.